Every change Diego makes this week touches the checkout page of his locally running shop. He would like to look at that page, not the home page, while Claude edits the code.

His first idea is to append `/checkout` to the `url` field in `.claude/launch.json`, the file that configures preview servers in the Claude Desktop Code tab. That won't work, because a localhost `url` must be only the server's origin. A path or query there is reported as a configuration error.

The way to reach a specific page is through the conversation. Diego leaves the address as the origin, lets the preview open, and then asks Claude to navigate there, for example: "Go to the checkout page in the preview."